**Briefing: the configuration files behind the Sentry autofix quickstart**

The Sentry autofix quickstart (`managed-agents/sentry-autofix` in anthropics/claude-quickstarts) runs Claude Managed Agents sessions that read Sentry issues over MCP. Its resources are set up with `./agents/setup.sh` and the `ant` CLI, and several errors trace back to one file each.

**`vault.yaml`** describes the vault, where the Sentry OAuth credential is kept. It needs this line:

```yaml
type: vault
```

Without it, or with an `ant` release older than 1.34, `ant apply` cannot identify the resource kind. Restoring the line or upgrading `ant` solves it.

**`environment.yaml`** must contain:

```yaml
allow_mcp_servers: true
```

When that setting is absent, the error is `mcp_egress_blocked_error`. Add it back and run `./agents/setup.sh` again.

**`agent.yaml`** names the Sentry MCP server's URL, and the platform matches credentials to servers by URL. A mismatch is one cause of `mcp_authentication_failed_error` on the first fix, or of `sentry-login` printing `validation status invalid`. The other cause is a Sentry organization that rejects the user-bound MCP OAuth token, through SSO enforcement for example. When the URLs agree, another sign-in will not help.

**`claude-lock.json`** is the lockfile. A startup message that it is missing or has no agent means the setup script has not run in that directory or the file was deleted, and running the script is the fix. Resources from an earlier run may still exist; `ant apply` would then create new ones, and the old ones should be archived in the Console.

Tool settings can also change in the Console, outside these files. A session that never calls a Sentry tool, or parks waiting for a confirmation, has had its tools disabled or set to `always_ask` there after an agent update. Set the five tools back to enabled and always allow in the Console.